**openssl gives me an uppercase fingerprint full of colons. One-liner for a cleaner form of my MCP tunnel CA's fingerprint?**

For a Claude Enterprise MCP tunnel, change to the directory that holds the certificate authority's `ca.crt` and run:

```bash
openssl x509 -in ca.crt -noout -fingerprint -sha256 | cut -d= -f2 | tr -d : | tr A-F a-f
```

The output is the certificate's SHA-256 fingerprint in lowercase hex with no colons. `cut` keeps the part after the equals sign, the first `tr` strips the colons, and the second lowercases the letters. Use a terminal with OpenSSL 3. If you're replacing the CA of a server certificate you supplied, run it on the `ca.crt` that signed the deployed `tls.crt`, and record the result as the old fingerprint.